# Three response headers to log on a Compliance API 503

An HTTP wrapper that keeps only the status and body throws away information needed for several Compliance API 503s.

## `retry-after`

Local sessions run on users' machines. When the API cannot read such a session's tags, the local session endpoints return:

```text
The tags of one or more sessions can't be read right now. Try again after the number of seconds in the `Retry-After` header.
```

Retry with exponential backoff and treat the header as a floor. If backoff suggests 2 seconds and `retry-after` says 10, wait at least 10. Send the same `page` cursor again.

## `x-should-retry`

This header settles the `deletion_not_run` case, a 503 `overloaded_error` carrying that value in `error.details.error_code`. It comes from `DELETE /v1/compliance/apps/projects/{project_id}` on a project in the new projects experience and from `DELETE /v1/compliance/apps/chats/files/{claude_file_id}` on one of its files. A value of `true` means back off exponentially and try again, allowing for a condition that can last a while. A value of `false` means the response will not change, so do not resend.

## `request-id`

Include this value when contacting your Anthropic representative, for instance about a local session 503 that recurs across runs. One case waits: persistent "Captured content" 503s caused by an unusable customer-managed encryption key. Raise those only if they go on while the key is usable. The impact is confined to that organization's transcripts; session metadata everywhere and the transcripts of other linked organizations are unaffected.